**Listing external key configs with AWS credentials**

An AWS access key ID, secret access key and session token, together with a region and an Anthropic workspace ID, are what the command below uses to list an organization's external key configs. Curl's `--aws-sigv4` option signs the request in place of a bearer API key. This is the Claude Platform on AWS form of List External Keys, a beta endpoint of the Claude API.

```bash
curl https://aws-external-anthropic.$AWS_REGION.api.aws/v1/organizations/external_keys \
    -H 'anthropic-version: 2026-10-21' \
    --aws-sigv4 "aws:amz:$AWS_REGION:aws-external-anthropic" \
    --user "$AWS_ACCESS_KEY_ID:$AWS_SECRET_ACCESS_KEY" \
    -H "x-amz-security-token: $AWS_SESSION_TOKEN" \
    -H "anthropic-workspace-id: $ANTHROPIC_AWS_WORKSPACE_ID"
```